**Q: We operate a Claude Code self-hosted runner, and a lifecycle hook of ours uses a `git://` remote. What changed for git in 2.1.280?**

Two things changed for git when it runs inside the self-hosted runner's lifecycle hooks. First, git there ignores hook folders and programs named in the runner's shared git files, so a lifecycle hook can't count on those being picked up. Second, local-path remotes and `git://` remotes there need `GIT_ALLOW_PROTOCOL`. The second change applies directly to your hook, and it would apply equally to a remote given as a local path. Both changes arrived in Claude Code 2.1.280 and are described for git in lifecycle hooks specifically.